**File search and shell commands in Claude Code 2.1.336**

Claude Code works on a codebase partly by finding files and running shell commands. Version 2.1.336 changed how fast the first happens and under what rules the second happens.

Glob is the tool that finds files by pattern. In large repositories it became faster because a pattern that names a folder now searches only that folder. The pattern below names `src`, so the search stays inside `src`:

```
src/**/*.ts
```

Shell commands come in foreground and background forms, and the release treated them separately. A new environment variable, `BASH_DEFAULT_BACKGROUND_TIMEOUT_MS`, lengthens the default time limit of background shell commands in Agent SDK and cloud sessions. Foreground timeouts are not affected by it.

Review of commands also widened. Auto mode, the mode in which a safety check examines Claude's actions, was changed to review more Bash and PowerShell commands. A related tightening reached computer use on macOS, which moved to newer safety rules: more clicks are refused, and some apps are view only.

Windows users received an extension of earlier work. Version 2.1.335 had shipped Bash fixes for long commands, path hints and the working folder. Version 2.1.336 changed those fixes to also apply on Team, Enterprise and API keys. Where the command split is unwanted, `disableWindowsBashCommandSplit` turns it off.